A support engineer fetches the record for one of her organization's Claude API tracing exports to check which workspaces are named on it. The names she expected are missing from the response, and she suspects the setup was lost.

Their absence is expected. The export is a telemetry destination, an OpenTelemetry destination managed through the Claude API's beta Telemetry Destinations endpoints. For an `include` or `exclude` destination, the workspace list isn't part of the destination object. Retrieving the destination shows its configuration, state and most recent delivery results:

```
GET /v1/organizations/telemetry_destinations/{destination_id}
```

Reading the workspace list takes a separate call that lists the destination's workspaces, newest entry first:

```
GET /v1/organizations/telemetry_destinations/{destination_id}/workspaces
```

She makes the second request with the same `destination_id` to see which workspaces are on the list.